A data manager is setting up side-effect tables for a new trial and asks which rows are needed and whether the arms get p-values.

Subsection 9.4.4, Safety Analyses, of the clinical-trial-protocol skill in Anthropic's anthropics/healthcare repository lays this out. All adverse events (AEs) are coded with the MedDRA terminology by System Organ Class and Preferred Term. Summary tables give n and % of participants with any AE, treatment-related AEs (Possible, Probable or Definite relationship), Grade 3-4 AEs by CTCAE severity grading, serious AEs, AEs leading to dose reduction, AEs leading to treatment discontinuation, and fatal (Grade 5) AEs. The denominator is the safety population, everyone with at least one dose.

There are no p-values. Comparison between arms is descriptive only, with no formal statistical testing, though a risk difference may be calculated if clinically relevant.